**REPL state persistence in the code execution tool**

REPL state persistence is a capability of Claude's code execution tool in the beta Claude Messages API, added in version `code_execution_20260120`. It keeps the state of the Python interpreter, such as variable bindings, from one request to another. Two conditions frame it: the feature applies with programmatic tool calling, and the state persists across requests that reuse the container.

```json
{"type": "code_execution_20260120", "name": "code_execution"}
```